**Q: What skills do I actually come out of AI Fluency for Scientists with?**

The Claude Academy course AI Fluency for Scientists (beta) lists three things you will be able to do by the end:

1. Get help analyzing sensitive data without sharing the data itself.
2. Ask for answers that you can check, with the code, assumptions and sources shown.
3. Hand off a whole workflow, and test whether you can trust the result.

You practice in short lessons of 2 to 7 minutes each, most of which are hands-on exercises in Claude.